**Q: In the contributor agreement for Anthropic's claude-code-playground, who exactly is "You"? We're a company with a parent and a couple of subsidiaries, so I'm wondering how we'd be counted.**

The claude-code-playground Individual Contributor License Agreement v2.2 defines "You" (or "Your") as the copyright owner, or a legal entity authorized by the copyright owner, that is making the agreement with Anthropic, PBC. For legal entities, it groups affiliates together: the entity making a contribution, plus all entities that control it, are controlled by it, or are under common control with it, are considered a single Contributor. A parent that controls your company and subsidiaries that your company controls would therefore count as one Contributor with you.